**Research Notes and Reports Compared: The Two Outputs of `/research`**

In Anthropic's claude-agent-sdk-demos repository, the research-agent demo defines its `/research <topic>` slash command in `research-agent/.claude/commands/research.md`. The YAML frontmatter at the top of that file, its metadata block, describes the command and hints at its argument:

```yaml
description: Start a focused research session on any topic
argument-hint: "<topic>"
```

The prompt that follows names two output directories, each tied to a different step of the command's strategy.

| | Research notes | Report |
|---|---|---|
| Step | Output Requirements (step 4) | Synthesis (step 5) |
| Directory | `files/research_notes/` | `files/reports/` |
| Content | Findings | A comprehensive synthesis |
| Stated rules | Clear, descriptive filenames; source URLs for citations | Spawn report-writer automatically after all research is complete |

The notes directory holds the gathered findings. Claude is directed to save them there, to name the files clearly and descriptively, and to include the URLs of the sources so that citations are possible.

The reports directory holds the synthesis. It is tied to a subagent called report-writer, a specialized helper agent, and the command puts a timing condition on it: "After all research is complete, automatically spawn report-writer". The word "automatically" makes the handoff part of the command's own instructions, and the opening clause means the handoff waits until research on every subtopic has finished.